An OpenTelemetry destination is what a user adds in the Claude Console to receive spans from the Claude API itself, as opposed to the spans that the Claude SDK emits. The Console's OpenTelemetry page has an "Add destination" button. Destinations are part of OpenTelemetry export, Anthropic's beta that sends traces for Messages API requests and Claude Managed Agents sessions to any platform that accepts OTLP, the OpenTelemetry Protocol.